A restaurant chain's developer is publishing a menu-costing plugin. After a dropped connection he reruns the script and is told the name is taken. Later, a version upload returns `404` although the plugin seems to exist.

On the Plugins API on Claude Platform, a `409` or `404` in response to an upload request almost never means that request was stored, yet neither is a firm no. For `409` with `plugin_name_taken`, the first thing to check is whether his own earlier attempt created the plugin. Other `409` responses follow the failure table for Create a plugin or Create a version.

For the `404`, he checks the IDs he sent and the API's other causes of a `404`. If none fits, he treats it as a `5xx`: the upload might have been stored, so he finds out before resending.